**Is the certificate trusted by my CA, and does it name my routes?**

Two outputs answer these questions for a self-issued Claude Enterprise MCP tunnel certificate: `tls.crt: OK` for trust, and a `DNS:` entry for every route's hostname or for the tunnel domain's wildcard. To produce them, work with OpenSSL 3 where `ca.crt` (your certificate authority's certificate) and `tls.crt` are kept, and replace the example hostname with one from your routes:

```bash
openssl verify -CAfile ca.crt -no-CApath -no-CAstore -x509_strict -purpose sslserver \
  -auth_level 2 -verify_hostname docs.abc123.tunnel.anthropic.com tls.crt
openssl x509 -in tls.crt -noout -ext subjectAltName
```

The full check also needs a matching key.